**Decision Guide: Handling Errors During Intake & Assessment**

This guide covers the three error conditions defined in Intake & Assessment, the first subskill of the Prior Authorization Review skill in the anthropics/healthcare repository.

**Is an MCP connector unavailable?** The skill relies on three MCP connectors for healthcare data: CMS Coverage for policies, ICD-10 for diagnosis codes and NPI for provider verification. All three are required. If one is missing, the skill has Claude display an "MCP Connector Unavailable" error that points to the README Prerequisites for setup, exit the subskill and return to the main menu. No option to continue is offered.

**Is overall clinical extraction confidence below 60%?** This figure is the average of the confidence scores from extracting clinical data out of the documentation. Under that threshold, Claude is told to show a "LOW CONFIDENCE WARNING", list the weak areas and offer three choices:
1. Continue, which may result in a pend or denial.
2. Request additional documentation.
3. Abort.

**Is an ICD-10 or CPT/HCPCS code invalid?** Under rubric.md, the file holding the skill's decision rules, an invalid diagnosis or procedure code leads to automatic PENDING status so that clarification or a corrected submission can be requested. The user picks one of these:
1. Provide a corrected code and retry validation.
2. Continue, with a PENDING recommendation.
3. Abort the review.

An invalid code also has to be remembered. The skill instructs Claude to store the validation failure status, because Step 5, the Medical Necessity Assessment, checks code validity under the rubric.md rules when it calculates the recommendation.